**Cancelling with the wrong identifier**

Aisha saved the identifier that came back when her on-call tool signed up for P1 incident notifications. Now she wants to cancel, and she plans to send that identifier.

The method `events/unsubscribe` in the Model Context Protocol (MCP) Events extension (SEP-3415, created 2026-10-05, status Final) does not accept the derived subscription `id` as input. It finds the webhook subscription by the same key as `events/subscribe`: `(principal, delivery.url, name, arguments)`. Aisha's client supplies three of those parts, while `principal`, the authorized caller, comes from the authorization layer.

```jsonc
{
  "jsonrpc": "2.0",
  "method": "events/unsubscribe",
  "id": 3,
  "params": {
    "name": "incident.created",
    "arguments": { "severity": "P1" },
    "delivery": { "url": "https://proxy.example.com/hooks/client123" },
  },
}
```

The top-level `id` here is the JSON-RPC request ID. The call returns an empty `Result`.